Who the buyers are (strategic, financial, or both) and which details to hide or disclose are settled as inputs before an anonymous sell-side teaser is drafted. The rest of the input list describes the business: how it makes money and what it does, its sector, its geographic footprint, 3-5 key selling points, and four financial metrics, namely revenue, EBITDA (an earnings measure), growth rate and margins. Collecting all of this is Step 1, "Gather Inputs", of the teaser skill in the Investment Banking plugin of Anthropic's anthropics/financial-services repository.